Provider files in the Claude for Financial Advisors plugin hold what is particular to asking one provider's system, the things that change when that system does. They cover how to word a question to it, which conversation a question belongs in, and what to do with an answer only it gives. Each provider has one folder, named as its connector is keyed in `.mcp.json`:

```
providers/<provider>/<job>.md
providers/cais/ask-caisey.md
```

The first line is the pattern and the second is an example.